**Q: I assumed `hover` and `mouse_move` in Claude's browser toolset were aliases, so I was going to route both through one validator. Any reason not to?**

They differ in what they accept, so a single validator would be wrong for one of them. In the browser use tool (`browser_toolset_20260801` on the Claude API), `hover` takes any `Target`, which can be a coordinate or a referenced element, and places the pointer over it without clicking. `mouse_move` takes only a `CoordinateTarget` and moves the pointer to that coordinate.

Your `hover` handler therefore needs to resolve element references such as `ref_2` as well as positions, while the `mouse_move` handler deals with coordinates alone. Both also accept an optional `tab_id`, defaulting to the active tab.